**Q: We'd like to give each person who uses our Mac app a daily allowance of Claude messages. Does App Attest tell us who's making a request?**

It doesn't. App Attest, the method that lets iOS and macOS apps authenticate to the Claude API directly from the device, identifies your app and not the person in front of it. The access tokens that Anthropic issues are scoped to your workspace and carry no end-user identity at all. A daily allowance is per-user logic, and any per-user logic has to be handled in your app itself. The same goes for anything else that depends on knowing which person is sending a request.